**Writing a rule that detects Purview-labeled uploads**

An alert rule that flags every Claude project upload whose Purview answer has the type `found` can flag unlabeled files too, because `found` can arrive with nothing in `labels`. That combination is in fact the only answer stating that the file contained no Microsoft Purview sensitivity label. Detecting a labeled file therefore requires examining the items in `labels` in addition to checking `type`. Both values belong to `purview_sensitivity_labels` on the `claude_project_document_uploaded` activity, which the Compliance API returns from `GET /v1/compliance/activities`.